A credential that is set only in your interactive shell is not enough when a different environment launches the Claude Code worker. That launching environment needs `ANTHROPIC_API_KEY`, `CLAUDE_CODE_OAUTH_TOKEN`, or the cloud provider credentials set as well. To learn which credential source resolves there, start an interactive session in the same environment and run `/status`. These two checks address the error `Could not resolve authentication method`, which appears when a session arrives at the API client holding no credential.